**Design note: one shared agent, two writers**

*Context.* Our support assistant runs on Claude Managed Agents, a beta whose requests carry `anthropic-beta: managed-agents-2026-04-01`. An agent there is a saved configuration, and a session cannot be created without one. We therefore called `POST /v1/agents` (CreateAgent) once, and every conversation starts with `POST /v1/sessions` (CreateSession) pointing at that agent. Two parties now edit it: a release pipeline and an internal admin page.

*Problem.* UpdateAgent (`POST /v1/agents/{agent_id}`) treats `version` as optional. Leaving it out makes the update unconditional, and whichever write arrives last wins. With two writers, the pipeline could replace an administrator's edit without either side noticing.

*Decision.* Both writers send `version`, which must be 1 or higher. This gives optimistic concurrency, meaning that the update is checked against the version the caller supplies. A mismatch comes back as a 409. On a 409 the writer fetches the agent again with GetAgent (`GET /v1/agents/{agent_id}`) and reapplies its change.

*Endpoints behind the admin page.* The page uses all six agent endpoints. Besides create, get and update, it fills its table from `GET /v1/agents` (ListAgents), its history panel from `GET /v1/agents/{agent_id}/versions` (ListAgentVersions), and its retire button from `POST /v1/agents/{agent_id}/archive` (ArchiveAgent). We dropped the planned delete button because agents have no delete endpoint.

*Safeguard.* The retire button asks for a typed confirmation. An archived agent is read-only and cannot be unarchived. Conversations already in progress carry on, but no new session can reference the agent, so a mistaken click would stop new support conversations until we created a replacement agent.